`DocumentBlockParam::from_file_id()` turns the ID of an uploaded file into a document block in the Anthropic Rust SDK (beta). The block can then go into a user message for the Claude API:

```rust
let question = MessageParam::user([
    DocumentBlockParam::from_file_id("file_abc123").into(),
    ContentBlockParam::text("Summarize this document."),
]);
```

An uploaded file is one of four origins for images and documents in this SDK; the others are bytes, a URL and base64 data.